# Design Note: A Group Detail Panel Backed by the Claude API's RBAC Groups API

**Goal.** An internal admin tool needs a panel that shows one RBAC (role-based access control) Group. The data comes from Get RBAC Group, a beta organization endpoint of the Claude API that retrieves a group by its ID.

**Precondition.** Only Claude Enterprise organizations have access to the RBAC Groups API. The panel is therefore built for a Claude Enterprise organization and has no use in any other kind.

**Field mapping.** The layout follows the values in the endpoint's example response.

| Panel element | Field | Example value |
|---|---|---|
| Heading | `name` | `"Engineering"` |
| Source label | `source_type` | `"direct"` |
| Role list | `role_ids` | `["rbac_role_016J8xVtKpDq3Wy9ZmN2hR4s"]` |
| Created | `created_at` | `"2024-10-30T23:58:27.427722Z"` |
| Updated | `updated_at` | `"2024-10-30T23:58:27.427722Z"` |

**Roles are a list.** `role_ids` is an array of role IDs, so the panel renders it as a list even though the example has a single entry. Its entries are IDs and not role names, and the example one carries the prefix `rbac_role_`.

**Source label.** The value `"direct"` is what the example shows for `source_type`. The panel prints whatever string arrives and does not hard-code that word.

**Timestamps.** Both `created_at` and `updated_at` are strings in the example, written with six fractional digits after the seconds and a trailing `Z`. The panel's date parser has to accept that form.